`NO_PROXY` in the agent (the Claude Code engine) of Claude Desktop on 3P names the hosts that skip the proxy, and it has limits on IP addresses and wildcards. IP addresses match literally, and CIDR ranges such as `10.0.0.0/8` are not supported. The character `*` disables the proxy entirely, but only when it is the whole value, as in this entry for the `env` block of Claude Code managed settings:

```json
"NO_PROXY": "*"
```

Inside a list, `*` is not a wildcard.